**Q: Our identity provider doesn't sign tokens with RS256. Can I still use the MCP authorization examples, or are they tied to it?**

You can use them, but you have to edit the algorithm. The Model Context Protocol (MCP) authorization example servers (protocol version 2026-07-28) are written to accept JWT access tokens signed with `RS256`, which the C# example spells `RsaSha256`. Replace it with the algorithm your authorization server, the service that issues the tokens, really uses. In TypeScript it appears as `algorithms: ["RS256"]` in the options of the `jose` library's `jwtVerify` call, and in Python as `algorithms=["RS256"]` in PyJWT's `jwt.decode` call.

Python adds one condition. Once you switch to a different algorithm there, the keys that the authorization server publishes must include an `alg` value.